**Worked example: a last pass before launching a Managed Agents agent**

A developer named Priya has built an agent on Claude Managed Agents through the first-party Claude API. The product is in beta, under the header `managed-agents-2026-04-01`. Before launch she runs an automated check and then considers two optional safeguards.

She begins with the prerequisites for the check: she updates Claude Code and configures the `ant` CLI for her agent's workspace. Then she calls the command from the Claude API skill that comes with Claude Code:

```text
/claude-api managed-agents-secure
```

The command examines her agent together with its environments and vaults, comparing them with Anthropic's secure deployment guide. Nothing is modified. Priya receives a report naming each setting to change and its recommended value, along with questions that only she can answer, and she applies the changes herself.

The first optional safeguard is the organization's IP allowlist, which limits the addresses that requests can come from. It suits organizations on the first-party Claude API whose requests leave from fixed public IP addresses that they control. Priya's servers have such addresses, so both conditions are met. An organization admin has to set the list up, so she sends the admin every address in use, knowing that a missed address can be locked out.

The second optional safeguard is an offline reviewer. This is a job she operates herself, which reads each session's events. Priya picks a nightly schedule and has the job cover every session that terminated or went idle.